**Q: Syntax for running the escalation skill in Anthropic's customer-support plugin? Customer name required?**

The name is optional. The customer-escalation skill, which packages a support issue into a brief for engineering, product, or leadership, is invoked like this:

```
/customer-escalation <issue description> [customer name or account]
```

The issue description comes first, and the square brackets mark the customer name or account as something you can leave off. Among the skill's usage examples is one that describes a whole segment and names no individual account:

```
/customer-escalation SSO login loop affecting all Enterprise customers
```

Another example does name the customer: `/customer-escalation API returning 500 errors intermittently for Acme Corp`.